# Handoff note: taking over an MCP tunnel deployed with Argo CD

Welcome to the rotation. Our Claude Enterprise MCP tunnel syncs through Argo CD and uses our own certificate authority (CA). These are the things to know before touching its setup step.

**Wait for a reason.** Run setup or revoke a CA only when a documented step or fix sends you there. The tunnel's page is in claude.ai under Organization settings > Tunnels (https://claude.ai/admin-settings/tunnels), and an Owner or Primary Owner opens it.

**Ask what the page shows.** A **Beta** badge, a **Beta token**, or the absence of a **Connect tokens** section marks a research preview tunnel. For such a tunnel, the repair steps are valid from release 3.0.0 onward. On anything earlier, follow the upgrade from research preview or contact your Anthropic account team.

**Read the commands with their defaults in mind.** Unless a step states something different, Helm commands use `values.yaml` and the name `mcp-tunnel`, and Docker Compose commands run in the install's deployment directory. An install with another name puts that name wherever `mcp-tunnel` appears, on linked pages too. Where Argo CD has no instructions of its own, use the Helm ones. The same fallback covers `kubectl apply`, Kustomize included.

**Rerun setup in three moves.**

1. Change the value:

   ```yaml
   setup.skip: false
   ```

2. Start a full sync. If the previous sync failed, start it the way the fix titled "An Argo CD sync fails at setup" describes.
3. Put `setup.skip` back to `true`. This last move is for installs with their own CA, which includes ours.

Leave the `mcp-tunnel` Secret in place throughout.